**Q: I've dropped some docs into my Claude skill's references folder. Do I need to say anything about them in SKILL.md?**

Yes. Anthropic's guide to building skills for Claude advises referencing bundled resources, the files packaged with the skill, clearly in the instructions. Its sample reads:

```markdown
Before writing queries, consult `references/api-patterns.md` for:
- Rate limiting guidance
- Pagination patterns
- Error codes and handling
```

Three pieces of information are packed in there. The path identifies the file, `references/api-patterns.md`. The opening phrase sets the moment to consult it, which is before writing queries. The bullets state its contents: guidance on rate limits, patterns for pagination, and error codes with how to handle them.